The copilot-kit-ag-ui quickstart, found at `managed-agents/copilot-kit-ag-ui` in the anthropics/claude-quickstarts GitHub repository, is a finance assistant chat app. It connects a Claude Managed Agent, whose loop Anthropic hosts, to CopilotKit's self-hosted runtime over the AG-UI protocol. Three layers take part. A browser app built with Vite and React talks to an Express server. The server sends `user.message` events to a Managed Agents session and receives an SSE stream with live previews in return. It then relays AG-UI events to the browser, where the chat is displayed.